**Q: For the legal-clinic cold-start interview, I figure I'll need to write up a description of how our motions and client letters are formatted. Right?**

No, you can hand over the documents themselves. The `/legal-clinic:cold-start-interview` skill in Anthropic's legal-clinic plugin works "templates-first," meaning it reads a document you upload and matches its format rather than asking you to describe it.

The target is ten to twenty documents across the interview, and the skill says more is better. The materials it asks for along the way are the clinic handbook, filing guides, local rules, intake forms, example case files, sample motions you have filed and sample client letters.